**Diagnosing "too little output" from Claude's JSON outputs**

Less data came back than expected from a Claude API request that uses a JSON schema in `output_config`. Four different causes produce that impression on supported models such as `claude-opus-5-6`, and each has its own fix.

**Is `stop_reason` equal to `"max_tokens"`?** The token limit cut the response off. The output may be short, incomplete, empty or out of line with the schema, and the cut can come before the limit is actually reached, so a low token count doesn't rule this out. Retry with a higher limit. The parameter is `max_tokens`, spelled `maxTokens` in the Java and PHP SDKs and `MaxTokens` in the C# and Go SDKs.

**Does the request set a stop sequence?** This is text that ends generation when it appears. It can end the JSON early only at a position where the schema allows that text, such as within a string value. Anywhere else, it is treated as output that doesn't match.

**Does an array hold only one item?** Look at the last property of the item schema. If it is long free text, such as a comment on a support ticket, it can cause the array to stop after the first entry. Mark that property as required, allow `null` if some inputs lack it, and list a short required property after it.

**Is a field just `{}`?** The schema probably describes an object without saying which keys it has. List the keys. If they can't be known ahead of time, model the field as an array instead.